A fitness-coaching service generates twelve-week training programs. A quick model writes them and checks in with a stronger model, whose guidance sometimes runs far longer than the developer wants for one check-in.

The service uses the Claude API's advisor tool (beta): the executor model does most of the writing, and the advisor model is consulted for planning. To bound the advice, the developer adds the optional `max_tokens` field to the advisor tool definition:

```json
{"type": "advisor_20260301", "name": "advisor", "model": "claude-opus-5-5", "max_tokens": 2000}
```

This limit covers the advisor's total output for each call, thinking plus text, so reasoning counts against it too. When a call reaches the cap, two things mark it. The advisor result block carries `stop_reason: "max_tokens"`, which the application can check, and a truncation note is appended to the advice that the executor sees.